**Faster, cheaper captions on a model that always thinks**

An online furniture shop generates short product captions with the Claude API. The developer has two wishes: spend less time and money per caption, and keep the model's reasoning text away from the storefront. His first idea is `thinking: {"type": "disabled"}`, but the model he uses has thinking always on and returns a 400 `invalid_request_error`.

The two wishes have separate answers. For cost and latency, the control on an always-on model is the effort level, set in `output_config.effort`. Lowering it is the way to cut both, and `low` minimizes thinking:

```json
{
  "output_config": {"effort": "low"}
}
```

He omits the `thinking` field, which gives adaptive thinking.

Hiding the reasoning takes no extra setting. Claude models with thinking always on omit the thinking text by default, so that goal never required disabling thinking.